**OEE benchmarks in Claude for Manufacturing**

The OEE reference in the `daily-production-report` skill of Anthropic's Claude for Manufacturing plugin gives two benchmarks for OEE, the product of availability, performance and quality. A plant reporting 60–70% is normal, and 85% is world-class. The file says OEE is the number everyone in operations knows by heart, and it draws a warning from that familiarity: a wrong OEE destroys trust in the whole report. Its illustration is a supervisor who sees 91% on a bad week and stops reading.